An engineer on a recipe-planning app sees a failure right after summarizing a chat with claude-sonnet-5-6. He assumes the summary was rejected and writes code to regenerate it, which changes nothing.

With Claude API compaction (beta, header `compact-2026-09-04`) on a model with preserved thinking, breaking a condition does not make the compaction block unusable. The API still accepts the block on later requests. The part that fails is the thinking in the kept turns, those that follow the block, and it fails on the first later request that sends it.

The compaction request can fail too. It runs the prefix check, which compares thinking blocks with the conversation that produced them, on the blocks it carries. A changed `system`, changed `tools` or an edited message can trip that check. He should look for such a change; the `thinking.block_binding.prefix_mismatch_behavior` setting governs what happens on a mismatch.